**Q: I need to change something that's scattered all over our codebase, and I'm nervous about missed spots and unwanted edits. How should I word it for Claude Code?**

Ask Claude Code to identify every affected place first and make the edits second. For a code migration, the Claude Code prompt library suggests:

```
migrate everything from the old logging API to the structured logger: identify every place that needs to change, then make the changes
```

For a wording change, you can also ask to see each occurrence in context and name the areas to exclude:

```
find every place we say "Sign up free" or a close variant, show me each one in context, then update them all to "Start free trial". leave tests and the changelog alone
```

Swap in your own APIs, phrases, and exclusions.